**Spotting leftovers from a previous swap in Claude for M365 storage**

Chats and skills can vanish from Claude for M365 on Windows when a Microsoft 365 update points the add-in at new, empty storage, and IT can respond by swapping the earlier store back in. A previous swap may have left folders behind on the same PC. To find out, close all Office apps and read the names inside the in-use `Default\IndexedDB` folder. Leftovers carry the suffix `.bak`. Continue only when no name has it; if even one does, halt the procedure without renaming or copying any folder.